Auto mode in Claude Desktop relies on a review of Claude's actions. On an LLM gateway, the model provider reviews by default and returns a verdict per action. If a session asks for that review and the gateway or provider doesn't meet the requirements, users see one of four outcomes: a card or notice about Claude Code's built-in safety check, no message while work continues, actions shown as `Blocked`, or failed Auto mode turns. The built-in check ends for all organizations on February 16, 2027, and then reviews none of these cases. An action that needs a review but gets no verdict waits for a user's approval or doesn't run.